**SCIM provisioning safeguards in Claude for Government**

SCIM provisioning, the directory sync between an identity provider and Claude for Government, changed in two ways in release 2026.09.16.1. It began rejecting requests to deactivate an organization's primary owner or a tenant's last admin until ownership is transferred or another admin is added. It also began returning an error that says what to do first when an identity provider deactivates, or changes the email address of, a member who is not yet linked to their directory entry.